**404 Not Found on a local session lookup**

404 Not Found from `GET /v1/compliance/apps/sessions/local/{session_id}` stands for four different situations, and the Compliance API response does not say which one occurred:

* No such session exists.
* The session belongs to an organization that the key cannot read, which includes sessions under another parent organization.
* Zero data retention is in effect for the session.
* Every captured call in the session has aged past retention.

The endpoint serves Claude Enterprise organizations and covers local sessions, which are conversations run on users' machines.